**Suppose we've had a similar kind of dispute with this counterparty before, but it isn't clearly the same one. How does the litigation-legal triage handle that, and what if nothing in our log matches at all?**

The `/demand-received` skill in Anthropic's claude-for-legal litigation-legal plugin calls your first case a type match: a similar matter type with the same counterparty in the past. Claude notes it as precedent or context. The skill treats the new demand as probably a distinct matter, but the earlier one still informs the response strategy. When the search of the matter log, `_log.yaml`, finds no match, the demand is regarded as novel and is treated as fresh.